**Q: I always assumed the quickest way to cut spend on a Claude agent was switching to a smaller model. Is that where to begin?**

Begin with prompt caching, which lets the Claude API bill repeated context at the cache-read price. It comes first in Anthropic's recommended order because it gives up nothing: quality was unchanged and responses got faster. In Anthropic's tests it reduced a research agent's cost by a factor of 4.8 to 7.2, and a small triage agent's cost by 83% to 86%. Model choice, by contrast, is a tradeoff between cost and intelligence.

To confirm caching works in an agent loop, look at the response's `usage`: if `cache_read_input_tokens` is small next to `input_tokens` plus `cache_creation_input_tokens`, check that caching is engaged and the prefix stays identical between requests.